**Does Anthropic see patient data if our staff upload it into Claude Desktop running on Amazon Bedrock?**

No. Claude Desktop on third-party (3P) is the deployment mode that routes model inference through a provider you configure, and on Amazon Bedrock it does not send user data, prompts, or completions to Anthropic. Anthropic therefore does not interact with protected health information (PHI) that a user uploads. The same holds on Google Cloud's Agent Platform, with one exception: if your organization turns on data sharing for a Claude model there, Anthropic gets access to prompts sent to that model and to its responses. To be HIPAA-compliant, you still need a BAA with your cloud service provider, and you should review any MCP servers for HIPAA compliance before connecting them.